A landlord with a few flats wants one click to handle a tenant's repair request: send a note to the plumber, tag the original message, and move it out of the inbox.

An action in Anthropic's Email Agent Demo can do all three through `ActionContext`, the object passed to the action's handler. Its direct email operations are `archiveEmail`, `starEmail`, `unstarEmail`, `markAsRead`, `markAsUnread`, `addLabel` and `removeLabel`. Each takes an email ID, and the two label methods also take a label name. For outgoing mail, `context.sendEmail` takes `to`, `subject` and `body`, while `cc`, `bcc` and `replyTo` are optional.

```typescript
const result = await context.sendEmail({
  to: "recipient@example.com",
  subject: "Email subject",
  body: "Email body content",
  cc: "cc@example.com"
});
await context.addLabel(emailId, "label-name");
await context.archiveEmail(emailId);
```